A research assistant for a construction firm went quiet for several minutes, and some API requests failed, just after an administrator changed the database pooler's mode without restarting anything. The assistant runs on self-hosted Claude Managed Agents, and the administrator was moving PgBouncer out of transaction mode ahead of the 0.20.0 upgrade.

These symptoms can follow when PgBouncer changes mode without a restart and the servers aren't restarted either. The switch has two steps. First, set the mode in `pgbouncer.ini` or in the provider's settings, covering any override for the database or user as well:

```ini
pool_mode = session
```

Second, make the servers reconnect. Someone who operates PgBouncer themselves stops it with its `SHUTDOWN` command and then starts it again. If PgBouncer is only reloaded, or a provider manages it, the Managed Agents servers must be restarted right after the change.